WhatsApp Business Skills is a plugin from Automations.app that appears in the Claude marketplace. It is meant for planning and optimizing messaging on WhatsApp Business. According to its listing, the plugin has skills for nine areas: Cloud API readiness, templates, opt-in, customer support, WhatsApp Flows, click-to-WhatsApp ads, ecommerce, reporting, and deliverability. The listing offers an "Add to Claude" option.